# `screenshot` and `cursor_position` compared: two tools that report the desktop's state

Most tools in a computer toolset driver act on the desktop and return nothing or a line of text. `screenshot` and `cursor_position` return data. This comparison covers subclasses of `BetaAbstractComputerToolset20260801` in the Anthropic TypeScript SDK, where the class is in beta.

| | `screenshot` | `cursor_position` |
| --- | --- | --- |
| Input type | `BetaComputerScreenshotInput` | `BetaComputerCursorPositionInput` |
| Input fields | None | None |
| Result type | `BetaScreenshotResult` | `BetaComputerCursorPositionResult` |
| Result shape | `{ data, mediaType: "image/png" }` | `{ x, y }` |
| Driver's scaling duty | Shrink the image to fit limits | Convert display pixels to screenshot pixels |

Both input types, though empty, are imported from `@anthropic-ai/sdk/resources/beta` like every other tool's (`anthropic.types.beta` in Python). `left_mouse_down` and `left_mouse_up` are the other two tools without fields.

The screenshot sets the unit of measurement, since Claude's coordinates are pixel positions in it. When the image is smaller than the display, the cursor report has to use the image's unit too:

```typescript
protected override async cursor_position(
  ctx: BetaToolsetCallContext,
  input: BetaComputerCursorPositionInput
): Promise<BetaComputerCursorPositionResult> {
  const { x, y } = await this.display.cursor();
  return {
    x: Math.floor((x * SCREENSHOT_SIZE.width) / DISPLAY_SIZE.width),
    y: Math.floor((y * SCREENSHOT_SIZE.height) / DISPLAY_SIZE.height)
  };
}
```

`this.display` is the driver's own desktop wrapper, and the two constants hold the screenshot and display dimensions.

The `screenshot` method, for example `return { data: await this.display.pngBase64(), mediaType: "image/png" }`, carries a risk that the cursor tool lacks. The SDK forwards the image without reading or resizing it, and the Claude API rejects one that exceeds the model's limits, which stops the run. The same holds for `zoom` images. A request in a long session may also contain more than 20 images, and each is then held to a stricter limit.